Setting up an encryption key is a one-time chore for the maker of a crossword-generator service, and she would rather not write a throwaway script for it. She assumed the API was the only path.

Claude Platform on AWS gives her a second option: encryption keys can be registered and attached in the Claude Console. For a single key, that removes the need for code.

The programmatic path is the external key group of the Admin API, where each route has its own IAM action:

```text
POST   /v1/organizations/external_keys        RegisterKey
GET    /v1/organizations/external_keys        ListKeys
GET    /v1/organizations/external_keys/{id}   GetKey
POST   /v1/organizations/external_keys/{id}   UpdateKey
DELETE /v1/organizations/external_keys/{id}   DisableKey
```

If she later automates her setup, registering a key through the API requires `RegisterKey`. For today's task, the Claude Console handles both registering the key and attaching it.